`anthropic.BetaEnvironmentListParams{}` and `anthropic.BetaEnvironmentGetParams{}` are the params structs for looking up Claude Managed Agents environments (beta) in the Anthropic Go SDK. An environment is the object a session references through `EnvironmentID`. The first struct goes to `client.Beta.Environments.List`, which lists environments. The second goes to `client.Beta.Environments.Get`, which also takes an environment ID and retrieves that one.

```go
environments, err := client.Beta.Environments.List(ctx, anthropic.BetaEnvironmentListParams{})
if err != nil {
    panic(err)
}

env, err := client.Beta.Environments.Get(ctx, environment.ID, anthropic.BetaEnvironmentGetParams{})
if err != nil {
    panic(err)
}
```